An engineer at a ski resort operator inherits a runbook for managing the company's connections to its MCP servers. One page uses a path under `/v1/organizations`, a newer note from a colleague uses a shorter path, and she needs to know which to build on.

Both refer to the management API for MCP tunnels, a research preview on Claude Platform. On June 22, 2026, that API moved from `/v1/organizations/tunnels` on the Admin API to `/v1/tunnels` on the Claude API, so the shorter path is the newer one. The new surface used the `workspace:manage_tunnels` WIF scope and this beta header:

```
anthropic-beta: mcp-tunnels-2026-06-22
```

The older runbook page could keep working for a time, because the previous surface remained available during a migration window. Her update changes three things together: the path, the header and the scope.